**"Allow for all tasks" is grayed out in Cowork**

A Claude Enterprise member's custom role and the organization-wide tool policy can both say "Always allow" for a connector tool while Cowork still grays out "Allow for all tasks" and ignores always-allow choices saved earlier. Write-capable tools are held back this way, and so are read-only tools the connector hasn't annotated as read-only, an annotation most custom connectors lack. The missing piece is Cowork's own organization setting, Allow "Always allow" for connector tools, which starts off and has to be turned on.